A florist network's AWS administrator gets a request in plain English: let the bouquet-advisor developer add a bucket, test it, see it, rename it and remove it. He has to turn those verbs into IAM actions.

The developer is setting up Enterprise Frontier Safeguards (beta) on Claude Platform on AWS, where a connected bucket is called a storage destination. Six `aws-external-anthropic` actions cover it, each allowed on `Resource: "*"`:

| Task | Action |
| --- | --- |
| Connect a destination | `RegisterAccountExternalStorage` |
| Run **Test setup** | `ActivateAccountExternalStorage` |
| View one | `GetAccountExternalStorage` |
| List them all | `ListAccountExternalStorages` |
| Change the display name | `UpdateAccountExternalStorage` |
| Delete a destination | `DeregisterAccountExternalStorage` |

Removing a destination does not delete the S3 bucket behind it. Once a workspace uses the bucket, its destination can't be deleted at all.